Tomas is the part-time IT person for a senior services charity, and he has been asked to roll Claude out to the staff. He has one free afternoon and wants to know what to study and how long it takes.

The Claude for nonprofits collection on Claude Academy has a group called "For admins: set up your organization". It holds four tutorials and one use case:

- "Claude for Nonprofits: Data handling and your AI use policy", tutorial, 25 min
- "Claude Enterprise Administrator Guide", tutorial, 20 min
- "Generate an AI policy", use case, 15 min
- "Claude Cowork Enterprise Admin Guide", tutorial, 20 min
- "Scaling workflows with Claude at your organization", tutorial, 15 min

Together the listed times come to 95 minutes, so Tomas can finish all five in his afternoon.